# Test plan for four SDK wrappers that create EFS workspaces

Imagine a company that maintains provisioning wrappers in Java, PHP, C#, and Go. Each wrapper uses the Claude Platform Admin API to create a workspace with Enterprise Frontier Safeguards (EFS) that is linked to a customer who holds their own storage bucket. These test cases catch naming and error-handling mistakes.

**Case 1: ID fields in Java.** Assert that the wrapper sets `userProfileId` and, for a customer with a registered key, `externalKeyId`. Both names end in a lowercase `d`.

**Case 2: ID fields in PHP.** Assert `userProfileID` and `externalKeyID`. PHP capitalizes both letters of `ID`, so a name copied from the Java wrapper should fail this case.

**Case 3: storage fields in Java and PHP.** The two languages agree here. Assert `safeguardsStorage` and `transcriptsStorage`, each holding the bucket registered for the customer.

**Case 4: all fields in C# and Go.** One set of expectations covers both languages:

```text
user_profile_id      -> UserProfileID
safeguards_storage   -> SafeguardsStorage
transcripts_storage  -> TranscriptsStorage
external_key_id      -> ExternalKeyID
```

The left column is the Admin API name. Every C# and Go name begins with a capital letter.

**Case 5: no key.** For a customer without a registered key, assert that the wrapper leaves the key field unset.

**Case 6: the Console fallback.** Simulate the Admin API returning `baa_confirmation_required`. In all four languages, the expected result is that the wrapper stops and tells an operator to create this workspace in the Claude Console, which is the route for that response.